**Q: How does one of my subagents learn which other agents it can message? Mine seems unaware of an agent Claude named a few minutes after it started.**

A non-fork subagent in Claude Code can receive a sibling roster: a system reminder listing `main` and every other named agent in the session. Each entry is a valid `to` value for the `SendMessage` tool.

Two conditions must both hold for the roster to appear. The subagent's tools include `SendMessage`, and at least one other agent has a name, either because Claude named it when spawning it or because it runs as an agent team teammate.

The roster is a snapshot from the moment the subagent starts, so agents named afterward don't appear in it. That matches what you observed.